The "After upload" stage of the checklist in Anthropic's Complete Guide to Building Skills for Claude lists five tasks for a skill that has been uploaded. The builder tests it in real conversations and monitors for under-triggering and over-triggering, where the skill activates too rarely or too often. The remaining tasks are to collect user feedback, iterate on the description and instructions, and update the version in the metadata.